# Worked Example: Reading a Get Invite Response from the Claude API

Suppose a developer calls `GET /v1/organizations/invites/{invite_id}`, the Claude API's beta Get Invite endpoint, and wants to find the address, role, status, creator and dates of an invite. The example 200 response looks like this:

```json
{
  "id": "invite_015gWxCN9Hfg2QhZwTK7Mdeu",
  "accepted_at": "2019-12-27T18:11:19.117Z",
  "created_by": {
    "type": "user_actor",
    "user_id": "user_01WxYzAbCdEfGhJkMnPqRsTu"
  },
  "email": "user@example.com",
  "expires_at": "2024-11-20T23:58:27.427722Z",
  "invited_at": "2024-10-30T23:58:27.427722Z",
  "rbac_group_ids": [
    "string"
  ],
  "role": "admin",
  "status": "pending",
  "type": "invite"
}
```

**Address, role and status.** The `email` field holds `user@example.com`. The `role` is `"admin"`, and the `status` is `"pending"`. Group IDs arrive in `rbac_group_ids`, which is an array of strings rather than a single value.

**Creator.** Unlike the fields just named, `created_by` is a nested object. Its own `type` is `"user_actor"`, and its `user_id` starts with `user_`, as in `user_01WxYzAbCdEfGhJkMnPqRsTu`. Code that wants this ID has to go one level down, from `created_by` to `user_id`.

**Dates.** Three fields carry timestamps as strings: `invited_at`, `expires_at` and `accepted_at`. Here `invited_at` reads `"2024-10-30T23:58:27.427722Z"` and `expires_at` reads `"2024-11-20T23:58:27.427722Z"`.

The remaining two fields, `id` and the top-level `type`, complete the set of ten in this example. All of the values shown are sample values from one example response, so they are not a complete list of what each field can hold.